**The Anthropic Python SDK retries on its own, so the default client should be fine for an agent with long background builds, yes?**

It does retry, but only 2 times by default. That is too few for async tools on the Claude Messages API, where your application keeps slow tool calls running between requests. A short API overload could use up both retries and end the loop while a build is still running. Anthropic's example loop raises the count:

```python
import anthropic

client = anthropic.Anthropic(max_retries=10)
```

Ten retries usually take under a minute, or longer if the API says how long to wait. The loop still ends if the last one fails or the SDK doesn't retry the error. If your work must outlast that, catch overload and connection errors and resend while calls are running, with a delay and a limit.